The TreppMCP connector, listed on the Claude marketplace, is in Trepp's words "a single gateway to Trepp's data, knowledge, and analytics." These three parts are the connector's three layers. Trepp states that what passes through the gateway is the same intelligence relied on by lenders, investors, servicers, rating agencies and regulators.